Doctolib estimates that writing code took 40 to 45% of an engineer's time before AI and roughly 20% about a year later, while time spent on review and specifications grew. In Anthropic's Claude Code case study, Doctolib Staff Product Manager Jean-Claude Kuo said, "Overall, this shift illustrates how Claude is helping our teams move from execution-heavy workflows toward more thoughtful, review-driven, and cross-functional ways of working."